# How to create a Claude Managed Agent, environment and session in Python

A Claude Managed Agents run needs three objects. The steps below follow the Claude Cookbook fraud-review agent for MongoDB Atlas (published June 22, 2026) and use the Python SDK, where these calls sit under `client.beta`.

**1. Create the agent.** The agent carries `model`, `system` and `tools`. In this code `MODEL` is the model name, `SYSTEM` is the system prompt string, and `TOOLS` is the list of custom tool definitions.

```python
agent = client.beta.agents.create(
    name="MongoDB Atlas fraud reviewer",
    model=MODEL,
    system=SYSTEM,
    tools=TOOLS,
)
```

The published notebook also passes `metadata={"anthropic_cookbook": "claude-cookbooks/cma-with-mongodb-atlas"}`. That argument only tells Anthropic which cookbook the agent came from, so it is safe to remove, as it has been here.

**2. Create the environment.** A cloud environment with limited networking leaves the agent one route to MongoDB: the round-trip through custom tools that your own application executes.

```python
environment = client.beta.environments.create(
    name="fraud-review-env",
    config={"type": "cloud", "networking": {"type": "limited"}},
)
```

**3. Create the session.** The session points at the agent and provisions the sandbox. It names the agent by both id and version, and the environment by id.

```python
session = client.beta.sessions.create(
    agent={"type": "agent", "id": agent.id, "version": agent.version},
    environment_id=environment.id,
    title="Fraud review",
)
```

**4. Print the Console link.** The session id in the cookbook's output starts with `sesn_`, and it completes a URL where you can watch the session.

```python
print(f"Watch in Console: https://platform.claude.com/workspaces/default/sessions/{session.id}")
```